**Where the project and workspace go when pausing a deployment on Google Cloud**

On Google Cloud (Anthropic managed), a request that pauses a Claude Managed Agents deployment states its project and workspace ID inside the URL, ahead of the `invoke` segment, with the location set to `global`. Authorization comes from the token that `gcloud auth application-default print-access-token` prints.

```bash
curl https://claude.googleapis.com/v1/projects/$ANTHROPIC_GOOGLE_CLOUD_PROJECT/locations/global/workspaces/$ANTHROPIC_GOOGLE_CLOUD_WORKSPACE_ID/invoke/v1/deployments/$DEPLOYMENT_ID/pause \
    -X POST \
    -H 'Content-Length: 0' \
    -H 'anthropic-version: 2026-10-21' \
    -H 'anthropic-beta: managed-agents-2026-04-01' \
    -H "Authorization: Bearer $(gcloud auth application-default print-access-token)"
```

The command calls the beta Pause Deployment endpoint.